**Deciding when, how and whether to use AI**

An actual decision about AI in creative practice has several parts: when to apply it, how to apply it, and when to step back and leave the work undelegated. Claude Academy's AI Fluency for Creative Work course breaks that decision down by pairing the steps for handing off work with the checks for doing so responsibly. This pairing is the Delegation-Diligence loop.